Farid, a Mac fleet administrator, tried to give Claude its iOS Simulator pane tools in the Claude desktop app on machines where managed settings require the sandbox. He wrote the value as `"true"` in quotes, and the tools stayed off.

The `allowMobileSimulatorToolsOutsideSandbox` managed setting is a Boolean, and only the Boolean `true` takes effect. The working entry in `managed-settings.json` has no quotes around the value:

```json
{
  "allowMobileSimulatorToolsOutsideSandbox": true
}
```

By default the key is unset, so Claude's simulator tools can be off where the sandbox is required, meaning `sandbox.enabled` is `true` and `sandbox.allowUnsandboxedCommands` is `false`. Once the key is `true`, builds and apps that Claude starts with the simulator tools run outside the sandbox. It requires Claude Desktop v5.1231.0 or later, and the terminal CLI ignores it.